A memory export pasted in from another assistant ends up as a private note in KoalaFix, the Claude marketplace connector for shared team memory. Three actions apply afterward: searching private memory locates the note, retiring it hides it, and erasing the original deletes it together with any team copies. Fetching such exports from other services is something KoalaFix does not do.